A document-management plugin knows the character length of every contract in a firm's library, and its author wants a rough way to turn those lengths into Claude API input tokens for planning.

Anthropic's measurement on its sample sublease agreement gives a reference point. The summarization request for that agreement consumed about 105,000 input tokens on Claude Opus 5.5 and about the same on Claude Haiku 5.5, which works out to roughly one token for every 2.8 characters. Anthropic's cost estimate applies this rate to an agreement of 300,000 characters and lists 108,000 input tokens for it. The plugin author can divide character counts by 2.8 for a first approximation on those two models. The ratio was measured on one sample request, and token counts on Claude Opus 5.6 can differ from those on Claude Opus 5.5.